# Decision guide: restore or rebuild a lost `data/` directory on a Docker Compose MCP tunnel

When a Docker Compose install of a Claude Enterprise MCP tunnel loses all of `data/`, one question picks the recovery path: is there a current backup? Both paths cover research preview tunnels only on release 3.0.0 or later.

**With a current backup, restore.** Restore `data/` with the same owner and mode, update the server certificate because the restored one can be expired, and create both containers again.

**Without one, rebuild.** Create the directory with `sudo install -d -m 0700 -o 65532 -g 65532 data`, store the connect token again without starting the stack, put the certificates back, and create both containers again. Skip the container step if switching to a certificate authority (CA) that setup added already did it. If the connect token is new, an Owner revokes the old one.

The certificate step differs by path and by host.

*After a restore, take the first match:*

| Order | Situation | Action |
|---|---|---|
| 1 | Your own server certificate | Copy in the current one |
| 2 | Added host | Copy the certificate from the first host |
| 3 | First host | From the deployment directory, run `docker compose run --rm -T setup renew-cert --output=dir:/data --renew-before=720h` |

*During a rebuild, take the case that fits:*

| Situation | Action |
|---|---|
| Your own CA, first host | Copy the CA in |
| Your own server certificate, any host | Copy the certificate in |
| CA that setup created, first host | Run setup with a new setup token |
| Added host without your own server certificate | Copy the certificate from the first host |

In both tables, an added host gets its certificate by copying.